**Q: What is the related-skills-surfacer skill in claude-for-legal for?**

It is a recommendation skill in the legal-builder-hub plugin, part of Anthropic's claude-for-legal GitHub repository, and it is invoked as `/related-skills-surfacer`. The skill looks at recent activity in your other plugins and checks whether a community skill is relevant to that work. Its stated reasoning is that "the community might have built the thing you're about to build." When it finds a relevant skill, it mentions it once, briefly and non-intrusively. The suggestion follows a pattern like "You've been doing X — community has a skill for Y that's related."